`input_examples`, the field that carries tool use examples on a tool definition, is compatible with tool search in the Claude API. A deferred tool, meaning one marked `defer_loading: true`, stays out of Claude's context until a search discovers it. At that moment the API expands the tool's definition, and its `input_examples` are expanded together with it.